A clinical trials coordinator has a memo to write and only a loose sense of how to organize it. She wants help with the shape before any finished prose exists.

The writing exercise in Claude Academy's AI Fluency for Scientists (beta) course starts with structure instead of a draft. After telling Claude who the one-page memo is for and what it should cover, she adds:

```
Don't draft it. First ask me up to three questions about what I want to say, one at a time. Then propose two different structures, each as a short outline, and tell me what each one emphasizes.
```

She answers the questions, which the course says is easier by speaking than by typing. Two outlines should follow. She picks the one that fits what she wants to say and tells Claude what she would change in it.